**If a key with `write:plugins` leaked, what could somebody change in our Claude Enterprise plugin setup?**

They could use every `POST` and `DELETE` endpoint of the Plugins API in the organization where that Enterprise Admin API key was created. The writes are:

- creating a plugin
- creating a new version of a plugin
- changing the served version, meaning the one members get
- deleting a plugin
- setting and removing installation settings, which control who can use an organization-owned plugin
- setting a marketplace's default installation setting for its plugins

Marketplace validation is allowed as well. The scope grants no reads, so on its own it cannot list plugins, look at version history or download archives. Keep such keys out of source control and do not share them.